**Q: We handle PHI. Where's the org-wide switch to stop members' personal connectors from working in Claude Tag channels?**

There isn't one. No organization setting turns personal connectors in Slack channels off entirely. Members' own claude.ai connectors are a path separate from Claude Tag's own connections: once a member allows it, their connectors can serve their own requests in a channel, and each one, Slack included, reaches whatever that member's account can.

What you can do is block individual connectors. A connector blocked for your organization under Organization settings › Connectors stays blocked in channels too. Count every connector you haven't blocked among the tools that must stay free of protected health information (PHI).